Computer use on Claude Fable 5.2 is declared with `computer_toolset_20260801`, the computer use toolset, on every platform other than Amazon Bedrock. It takes the place of the earlier tool, `computer_20251124`, which Claude Fable 5.2 rejects with a 400 error on those platforms. They are the Claude API, Claude Platform on AWS, Claude Models on Google Cloud (both Anthropic managed and Google managed) and Claude in Microsoft Foundry. Amazon Bedrock is the single platform where `computer_20251124` doesn't trigger that error.